**Porting a Claude batch request to another platform**

A developer adapting the example batch request from the Claude API to Claude Platform on AWS or Google Cloud (Anthropic managed) changes the URL, the authentication and the way the workspace is given. On AWS that means the `aws-external-anthropic.$AWS_REGION.api.aws` host, SigV4 signing and an `anthropic-workspace-id` header. On Google Cloud it means `claude.googleapis.com`, a bearer token from `gcloud` and a workspace ID in the path. The model ID remains `claude-opus-5-5` and the version header remains `anthropic-version: 2026-10-21` in every Create a Message Batch example.